`requires_action` appearing again just after your reply has one possible explanation in a restart error. In Claude Managed Agents (beta) with async tools, an idle event has `requires_action` when a call waits on you. If an `exhausted` error from outside a model request (a `session.error` event with `retry_status` type `exhausted`) comes as the thread starts to run again, and a call still waits on you, the thread goes idle with that same reason. Its scripts stay open, and what you sent stays unread until the thread gets its next input.